**Q: Can I write my Anthropic federation rule from memory of Entra's claims, or is inspecting a real token worth it?**

Inspect one. For Workload Identity Federation (WIF) to the Claude API, request a token for your Azure managed identity, decode the payload, and confirm the claims that the rule must match. A v2.0 Microsoft Entra ID token carries:

- `iss`: `https://login.microsoftonline.com/<TENANT_ID>/v2.0`
- `sub` and `oid`: the same object ID
- `aud`: `<APP_ID>`, the audience app registration's client ID
- `tid`: your tenant ID
- `azp`: the calling identity's client ID
- `ver`: `"2.0"`
- `exp`: a number such as `1775527120`

Look at `ver` before continuing. If it reads `1.0`, the claim names and values differ from this list, which can happen when you reuse an existing registration that emits v1.0 tokens.